**Q: Which fields go in `plugin.json` for a Claude plugin?**

The manifest at `.claude-plugin/plugin.json` has six fields that every Claude surface and Anthropic's directory read: `name`, `displayName`, `version`, `description`, `author`, and `license`. Note that `author` is an object with `name` and `url`.

```json
{
  "name": "expense-reports",
  "displayName": "Expense Reports",
  "version": "1.0.0",
  "description": "File, track, and approve expense reports from a conversation, using your finance system's connector and your company's approval rules.",
  "author": { "name": "Example Corp", "url": "https://example.com" },
  "license": "MIT"
}
```

Swap in your own values. Choose `name` carefully, since people install the plugin by it and it should never change after release. If you drop `license`, the directory requires a `LICENSE` file in the plugin folder instead.